`anthropic-version` is an optional string header accepted by the Claude API's List Federation Rules endpoint, `GET /v1/organizations/federation_rules`. The example request sets it to `2026-10-21`. It is separate from the `Authorization` header, which must carry an OAuth access token with the `org:admin` scope, because Admin API keys are not accepted.

```bash
curl https://api.anthropic.com/v1/organizations/federation_rules \
    -H 'anthropic-version: 2026-10-21' \
    -H "Authorization: Bearer $ANTHROPIC_API_KEY"
```